Scattered through the code of a wedding planning app are dozens of `Console.WriteLine` lines, one before every call to Claude, added so the team could see what was being sent. A new hire goes looking for a switch on `AnthropicClient` that would replace them all and finds nothing. The search comes up empty because the Anthropic C# SDK does not offer a logging option. Its answer is middleware, meaning code of your own that is registered with the client. Build the middleware with `Handler.Create()`, put the request logging inside it, and assign it to `Handlers` at the moment the client is created. The logging code then lives in one place, next to the client setup.